# Scenario: briefing a pilot group on Claude Code sign-in

Dana administers an organization that uses Claude Desktop with Amazon Bedrock. She is about to let a pilot group sign in from Claude Code 2.1.336, which will apply some values saved under **Organization settings > Desktop 3P** in the Enterprise Admin Console. She reads those pages to learn what the developers need to hear.

On the **Connectors** page, **Allowed plugin MCP servers** has entries. Because the field is filled in, Claude Code will ignore MCP servers that developers or their projects set up on their own. Dana puts that first in her message.

**Allow local MCP servers**, on the same page, is off. In Claude Code 2.1.335 or later, local (stdio) servers added by developers, projects, and plugins won't start, and they will vanish from `/mcp`. She warns that any hook checking tool calls through one of them will stop doing so. She also notes for herself that this switch leaves servers at a URL alone, even at a `localhost` address.

On the **Connection** page, **Bedrock base URL** holds an address. Model requests from Claude Code will go there, and whoever runs it will receive the developers' prompts and what signs each request. Dana confirms who operates that address. The equivalent field for another cloud provider works the same way.

Last, **OTLP endpoint** on **Telemetry & updates** is filled in, with prompts and responses selected under **Content capture**. Terminals will send that content to the organization's OpenTelemetry collector, and a different collector named in a computer's managed settings would stop getting it. Claude Code gives developers no question about this, so Dana states it in the briefing.